The code `file_not_found` in the Claude Messages API is one of five error codes for text editor code execution results. The other four are `execution_time_exceeded`, `too_many_requests`, `unavailable` and `invalid_tool_input`. The code is written to `error_code`, and an `error_message` string may accompany it but is not required. Both fields belong to the object of type `text_editor_code_execution_tool_result_error`.

```json
{
  "type": "text_editor_code_execution_tool_result",
  "tool_use_id": "TOOL_USE_ID",
  "content": {
    "type": "text_editor_code_execution_tool_result_error",
    "error_code": "invalid_tool_input"
  }
}
```